**Q: My best campaign is doing great and I'm itching to double the budget. Will the ad-manager skill go along with that?**

It is set up to recommend a smaller step. The Change Playbook of the ad-manager skill in Anthropic's small-business plugin says to increase a budget when three conditions hold: cost per result is stable or improving, frequency is under 3, and the campaign has 30+ days of history. Even then, the increase should be no more than 20-30% at a time. The playbook's reasoning is that larger jumps reset the ad platform's learning, so results get worse before they get better. Claude is told to explain this to the owner, who will otherwise ask why not double it. The playbook's example raises a daily budget from USD 60 to USD 75.